**Does the chosen Rivet receiver support User OAuth?**

If install page redirects fail or the OAuth callback errors in a Zoom Rivet app, the redirect URI and state store are not the only suspects. The developer should also confirm that User OAuth is supported by the receiver mode the app runs in, with particular attention if that is the Lambda receiver, which is flagged as a caveat. The check and its warning belong to "Rivet Common Issues", the troubleshooting guide of the `rivet-sdk` skill in the Zoom plugin for Claude.